**Which headers can be dropped from a tunnel certificate request**

While tidying a shared HTTP client, Dario wants to strip every header his team's requests don't need. One call registers a CA certificate for an MCP tunnel, and he can't tell which of its two Anthropic headers is required.

The call is Create Tunnel Certificate on the Claude Admin API, `POST /v1/organizations/tunnels/{tunnel_id}/certificates`. It is in beta, so `anthropic-beta` has to stay and must contain this value:

```
anthropic-beta: mcp-tunnels-2026-05-19
```

The `anthropic-version` header is optional for this endpoint, so Dario may keep or remove it.

He should not swap in `mcp-tunnels-2026-06-22` on this path. That value goes with `/v1/tunnels` on the Claude API, the replacement that new integrations should use. The Admin API endpoint is deprecated and will be removed after a migration window.